A regional theater's operations manager, Dale, has been asked to connect Claude to the company's Okta login by Friday. He wants to know what to gather before blocking out an afternoon. Setting up Okta single sign-on (SSO) for Claude has three access prerequisites.

First is the right role in Claude: Owner or Primary Owner on a Team or Enterprise plan, or Admin in a Console organization (which also needs a parent organization). Second is Okta administrator access. Third is a company domain already verified in Claude's Identity and access settings; the article "Set up single sign-on" describes the full path, including domain verification.

Dale is an Owner on the theater's Team plan but has no Okta administrator access, so he books the session together with the contractor who does, and he verifies the domain beforehand.